Passwords, secrets, sensitive information, and private conversations should be kept out of a demonstration that is sent to Claude: don't type them and don't show them. The reason is the scope of capture when you record a skill in Cowork in Claude for Mac (Pro, Max, Ultra, and Team plans). All that appears on screen from start to finish is included, and so is your speech. Shut the files, apps, and conversations you want left out before the session begins.